**Do I need to create all those subfolders for an Agent Skill?**

*I'm making my first Agent Skill and every example has scripts, references and assets folders. Will mine break if I skip them, or if I add a folder with a different name?*

It won't. In the Agent Skills format, a skill is a directory, and the only file it must contain is `SKILL.md`, which carries the metadata and instructions. The `scripts/`, `references/` and `assets/` directories are optional. They are recommended conventions for sorting common kinds of content: executable code, documentation, and static resources such as templates. A skill directory may hold any other files and directories you want, so a folder with your own name for it is allowed, and a skill made of `SKILL.md` alone is complete.